# Decision guide: from Zoom RTMS symptom to likely cause

The Zoom plugin in anthropics/knowledge-work-plugins, a partner-built Claude plugin, includes an RTMS runbook with a fast decision tree. RTMS is Zoom's backend-first media ingestion, as the runbook characterizes it. The tree pairs four symptoms with the causes to suspect.

| Symptom | What the runbook points to |
|---|---|
| No media at all | Lifecycle event not received, or wrong webhook route |
| Duplicate streams | Delayed webhook response, or no active-session guard |
| Handshake or auth errors | Wrong credential pair, or wrong session ID field |
| Frontend appears idle | Backend bridge not connected, not an RTMS source issue |

**If streams are duplicated,** look at how the webhook handler answers. The runbook's pattern is to respond `200` immediately and move heavy work to asynchronous processing, because a slow response can trigger retries and duplicate stream attempts. The same pattern includes verifying the webhook signature when a secret token is configured.

**If the handshake or auth fails,** check the credential pair and then the ID field, which depends on the Zoom product. Meetings and Webinars use `meeting_uuid`, while the Video SDK uses `session_id`. Stream context comes from `rtms_stream_id` in the payload. The runbook warns that the wrong ID field commonly breaks the handshake or the signature.

**If nothing arrives,** establish whether the lifecycle event ever reached the service and whether the webhook route is the right one.

**If only the frontend looks quiet,** inspect its bridge to the backend. The runbook does not attribute this symptom to the RTMS source.